# Briefing: presenting a Claude Code command in a marketplace

**Subject.** The plugin-dev plugin in anthropics/claude-plugins-official includes a command-development skill, and that skill's marketplace guide gives advice on how a distributed slash command should be presented. The advice covers discovery, through a description and keywords, and demonstration, through a showcase example.

**Description.** A command's frontmatter, the YAML block at the top of its Markdown file, has a `description` field, and the guide asks that it be descriptive. "Review pull request with security and quality checks" is offered as the good case. "Do the thing" is offered as the bad one because it is vague.

**Keywords.** The guide suggests placing searchable keywords in an HTML comment within the command file. Its sample line is `KEYWORDS: security, code-review, quality, validation, audit`. The stated purpose is to help users discover the command when they search the marketplace for related functionality.

**Showcase.** The recommended demonstration has three parts, illustrated with a made-up code analysis command running a quick security audit.

1. A ready-to-try invocation appears under "Try it now":

```
/analyze-code src/ --security
```

2. A "What you'll get" list names the benefits. In the example these are security vulnerability detection, code quality metrics, performance bottleneck identification and actionable recommendations.

3. Sample output shows what a result looks like. The invented report lists two critical findings (an SQL injection risk in users.js:45 and an XSS vulnerability in display.js:23), a count of five warnings, and numbered recommendations, the last of which is to run `/analyze-code --fix` for auto-fixes.